**One broken policy file stops every launch**

Gareth manages Macs at an engineering firm. He hand-edited a policy file, left a syntax error, and now Claude Code exits with code 1 at startup, although a second valid policy reaches the same machines:

```text
/Library/Application Support/ClaudeCode/managed-settings.json: Managed settings document could not be parsed as a JSON object; none of its settings are in effect. Fix or remove it.
```

Managed settings are the policy documents an organization deploys. When one is present but can't be parsed as a JSON object, Claude Code names the failed source before the message and exits. It refuses to start even when another admin source delivers a valid policy.

Failing closed is deliberate: Claude Code can't enforce settings it can't parse, and starting anyway would run sessions without the organization's controls. Gareth fixes the named file so it parses as a JSON object, or removes it.